For four months Oluwaseun has been a Member of the Model Context Protocol (MCP) project, and her manager asks when she will be able to merge changes that the company cares about.

Merge rights belong to the Maintainer role, a steward of a specific area under SEP-2148, the MCP Contributor Ladder (a Final process proposal created 2026-01-15). She is not eligible yet, because the role requires at least 6 months as a Member with sustained, high-quality contributions. She must also demonstrate leadership in working groups or significant initiatives and show that she can represent MCP's interests above an employer's or organization's, which her manager should know in advance.

The remaining requirements are a deep understanding of the MCP vision, roadmap and design principles, an understanding of how her area affects real-world AI integration and model interaction patterns, and completed security and governance onboarding.